**Following two deliveries through a Python wake-up service**

Consider a service that wakes a worker for a Claude Managed Agents self-hosted environment, where tools execute on the developer's infrastructure. At startup it builds `client = anthropic.AsyncAnthropic(auth_token=environment_key)`. The process environment also holds `ANTHROPIC_WEBHOOK_SIGNING_KEY`, which the client picks up for webhook verification. Two deliveries then reach `async def handle(raw: bytes, headers: dict[str, str])`.

**Both deliveries** meet the same first line, which turns the body bytes into text and verifies them against the headers. The signing key is not an argument:

```python
event = client.beta.webhooks.unwrap(raw.decode(), headers=headers)
```

**Delivery A** carries some event type other than `session.status_run_started`. The handler compares `event.data.type`, finds no match, and replies `{"status": "ignored"}`. The queue is left alone.

**Delivery B** has the type `session.status_run_started`. The handler schedules `drain()` with `asyncio.create_task` and replies `{"status": "accepted"}` without waiting, as the run would exceed the delivery timeout. The rest happens in the background task:

```python
async for work in client.beta.environments.work.poller(
    environment_id=environment_id, environment_key=environment_key,
    block_ms=None, reclaim_older_than_ms=2000, drain=True, auto_stop=False,
):
    await client.beta.environments.work.worker(workdir="/workspace").handle_item(
        work_id=work.id,
        environment_id=environment_id,
        session_id=work.data.id,
        environment_key=environment_key,
        work_secret=work.secret,
    )
```

Each claimed item contributes three of the five arguments (its ID, its session's ID and its secret), and the service supplies the environment ID and key. The secret is always forwarded so that sessions with memory stores do not fail at claim time.

Delivery B thus passed through verification, acknowledgement and a background drain, in that order, and the process had to remain up until the poller found the queue empty.